**Annotated listing: where a sublease extraction list sits in a Claude project plan (Python)**

Planning a legal summarization application on Claude has three stages that precede the build: deciding whether to use Claude, determining the details to extract, and establishing success criteria. The middle stage can leave behind something as small as this Python list, written for sublease agreements:

```python
details_to_extract = [
    "Parties involved (sublessor, sublessee, and original lessor)",
    "Property details (address, description, and permitted use)",
    "Term and rent (start date, end date, monthly rent, and security deposit)",
    "Responsibilities (utilities, maintenance, and repairs)",
    "Consent and notices (landlord's consent, and notice requirements)",
    "Special provisions (furniture, parking, and subletting restrictions)",
]
```

**The shape.** All six strings pair a topic with a parenthetical that spells out its contents.

**String one.** A sublease summary built from this list tracks three roles rather than two, because the original lessor appears next to the sublessor and the sublessee.

**String three.** Time and money share an entry: two dates (start and end) and two amounts (monthly rent and security deposit).

**The remaining four.** These cover the property, who handles utilities, maintenance and repairs, the landlord's consent and notice requirements, and special provisions on furniture, parking and subletting restrictions.

**Looking back to the first stage.** One indicator for choosing Claude is a wish for clear, concise and standardized summaries. Claude can follow a predetermined format, which helps legal professionals absorb key points quickly and compare one document with another. A fixed list of topics is a natural basis for such a format. The list says nothing about citations, so a team that wants verifiable output also prompts Claude to cite each referenced legal point accurately.

**Looking ahead to the third stage.** With the topics settled, the team still has to define how the resulting summaries will be judged.